GC AI takes a lawyer's question, issue, contract, or document and routes it through governed workflows designed for common in-house tasks: contract review, regulatory research, and internal legal guidance. The platform is built on agentic infrastructure, but its focus is reliable, operational outputs rather than open-ended model interaction. For consistency, it embeds a legal department's approved positions, risk tolerance, preferred language, and internal guidance into those workflows.